Logs from a airport-shuttle texting service show weather lookups that never ran, although Claude Opus 5.6 requested them. The developer's handler assumes that a reply is either words or a function call, so it sends the words and stops.

In the Claude Messages API, one assistant turn can hold both. When using tools, Claude often comments on what it is doing first, so the `content` array may contain a `text` block followed by a `tool_use` block:

```json
{
  "role": "assistant",
  "content": [
    {
      "type": "text",
      "text": "I'll help you check the current weather and time in San Francisco."
    },
    {
      "type": "tool_use",
      "id": "toolu_01A09q90qw90lq917835lq9",
      "name": "get_weather",
      "input": { "location": "San Francisco, CA" }
    }
  ]
}
```

The `tool_use` block is the call. It carries an `id`, the tool's `name`, and the `input` arguments. The handler should go through the whole array, pass the text to the rider, and run the call.